Task 4 (Chart Generation) of the initiating-coverage skill in `anthropics/financial-services` requires at least 25 charts and permits 1-10 optional ones, for a total of up to 35. Four of the charts are mandatory: chart_03 Revenue by Product (stacked area), chart_04 Revenue by Geography (stacked bar), chart_28 DCF Sensitivity (heatmap), and chart_32 Valuation Football Field. The task's reference file calls these four critical for the valuation and financial analysis sections of the report.